**An `ASK_FIRST` list fails open**

`ASK_FIRST`, a set of tool names that a `confirm` approval callable asks a person about, has a gap: any tool missing from it is approved, and that includes tools you implement later. In the beta computer toolset for the Claude Python and TypeScript SDKs, the fail-closed design inverts the test. It approves the four tools with no effect on the desktop and asks about the rest:

```python
def confirm(context: BetaComputerConfirmContext) -> bool:
    if context.member in {"screenshot", "zoom", "cursor_position", "wait"}:
        return True
    return ask_user(f'Allow the "{context.member}" tool?')
```

`ask_user` is your own prompt function.